**Self-test: operating Claude Managed Agents**

Five questions on Claude Managed Agents, a beta product that uses the header `managed-agents-2026-04-01`, each followed by its answer.

**1. A scheduled run never produced a session. Which webhooks tell you?**
`deployment_run.failed` and `deployment.paused` cover scheduled runs that fail to start a session.

**2. Match each remaining condition to a webhook: a session reaches its budget, a session terminates, an MCP OAuth credential cannot refresh.**
In order, they are `session.budget_reached`, `session.status_terminated`, and `vault_credential.refresh_failed`.

**3. Which CLI options list the event that explains why a session went idle?**

```
--type session.status_idle --order desc --max-items 1
```

The same request elsewhere sets `types` to `session.status_idle`, `order` to `desc`, and `limit` to `1`. In curl the first parameter is `types[]`, and C# and Go capitalize all three as `Types`, `Order`, and `Limit`.

**4. True or false: a `running` session needs nothing from you.**
False. With workflow runs open, or in a session with async tools, a tool call can wait for your answer while the status stays `running`. Each call should be answered when its event arrives. Separately, an `agent.tool_use` event in a self-hosted sandbox, one on your own infrastructure, can be waiting for that sandbox to return the tool's result.

**5. Is Managed Agents eligible for Zero Data Retention (ZDR) or HIPAA Business Associate Agreement (BAA) coverage?**
Not currently. The one ZDR exception is self-hosted Managed Agents under Legacy ZDR. Sessions are stateful resources, and their transcripts persist until you delete them.